# Design note: one Claude Code telemetry backend for several teams

**Goal.** Several departments use Claude Code and export OpenTelemetry data over OTLP, the OpenTelemetry export protocol, to one backend. Reports must separate them, and the collector expects rotating tokens.

**Labelling.** Each team gets custom attributes through the `OTEL_RESOURCE_ATTRIBUTES` environment variable, written as comma-separated key=value pairs:

```bash
export OTEL_RESOURCE_ATTRIBUTES="department=engineering,team.id=platform,cost_center=eng-123"
```

**Placement.** With default behavior, Claude Code puts these attributes in the OTLP resource block and also on metric datapoints and events. Values with high cardinality, meaning many distinct values, raise storage cost in the metrics backend when they sit on datapoints. Department, team, and cost center have few values, so the design keeps the default. If a high-cardinality key is added later, this setting confines custom attributes to the resource block:

```bash
export OTEL_METRICS_INCLUDE_RESOURCE_ATTRIBUTES=false
```

**Key names.** Custom keys should avoid the standard attributes that Claude Code sets itself. On a collision, such as a custom `user.id`, datapoints and events retain the built-in value. `client.platform` and the repository attributes are the exceptions, since a custom value can replace them.

**Authentication.** Rotating tokens call for dynamic headers, which Claude Code obtains by running a script. That constrains the protocol: the feature works with `http/protobuf` and `http/json` only. A `grpc` exporter would be limited to static headers from `OTEL_EXPORTER_OTLP_HEADERS` and its per-signal variants, so the design selects `http/protobuf` and rejects `grpc`.